**As far as I remember, the Workspaces page in the Claude Console is view-only when your account comes through AWS. Still true?**

No. On Claude Platform on AWS, the **Workspaces** page shows your per-region workspaces, and someone signed in with the Admin role can also create, rename, and archive workspaces from it. The role isn't the only control, though. The page reads and writes through the AWS gateway, where IAM actions are checked, so what an Admin or a Developer can view and manage there depends on the IAM policies of the principal who signed in. The spend limits on that page are the exception: they don't pass through the gateway, so IAM action checks don't apply to them.